**`can't receive cross-session messages (off in that session)`**

This condition can appear on a session's row in Claude Code's listing of reachable sessions (`/list-agents`). It has two possible causes: cross-session messaging isn't available in that session, or its `crossSessionInbound` setting is `refuse`. Claude Code refuses a message to such a session before it leaves the sending machine. The result under Claude's `SendMessage` call begins `Not sent` and names the reason. After the cause is fixed in the target session, a later listing stops showing the condition and Claude can message it.